Two questions come up when a browser lands on your redirect URI after a customer approves a Linked billing app (Claude Platform OAuth, in beta). Is this the browser that started the approval, and did the redirect really come from Claude? The first is answered by comparing the callback's `state` with the one saved on your back end. For the second, look at `iss`: the expected value is `https://identity.anthropic.com/users`. The redirect itself is sent by `auth.claude.com`. Go no further with the flow if either parameter is absent or holds something different.